Slack's notice "Agents can only be added at the start of direct messages." appears after mentioning `@Claude` in an existing DM with another person, and it leaves two ways to continue with Claude Tag:

* **Private channel with the same people**: the notice offers to move the conversation to a private channel that includes Claude. Accept the offer, then mention `@Claude` in the new channel.
* **One-to-one DM**: message Claude directly.